**`ThreadUnsupportedFeatureName` (Claude Messages API)**

`ThreadUnsupportedFeatureName` is a string type in the Claude Messages API. Its values name request fields and organization settings that Threads do not support. There are six: `"cache_control"`, `"context_management"`, `"fallbacks"`, `"hipaa"`, `"inference_hooks"` and `"thinking"`. The type supplies the entries of the `unsupported` array in the `ThreadUnsupportedRequestErrorDetails` error object.

```json
{
  "error_code": "thread_unsupported_request",
  "unsupported": ["cache_control", "thinking"]
}
```